**Reply mode storage is not universal in Claude Tag**

The reply mode, `reply_mode` in the Claude Tag API's JSON, controls how Claude takes part in a Slack channel. Some channels are unable to store any value for it, and a channel stored under an Enterprise Grid's ID can be among them. Such a channel keeps whichever mode people choose in Slack. The Claude Tag API is in beta and available only to Claude Enterprise organizations.